An organization-wide limit on Claude Platform stays in force regardless of how its workspaces are configured. If the limits given to separate workspaces total more than the organization's limit, the organization's limit still applies. The same principle covers a single oversized value: when the Rate Limits API is used to give one workspace a rate limit higher than the organization's, the API saves that number but enforces whichever of the two is lower.